# Worked example: following a `get_forecast` call in the Python MCP SDK

Suppose a client calls the forecast tool of the Model Context Protocol (MCP) weather server tutorial with `latitude=38.581234` and `longitude=-121.494456`. The server uses the Python MCP SDK 2.4.0 or higher.

```python
@mcp.tool(title="Get Weather Forecast", annotations=WEATHER_TOOL_ANNOTATIONS)
async def get_forecast(
    latitude: Annotated[float, Field(ge=-90, le=90, description="Latitude of the location")],
    longitude: Annotated[float, Field(ge=-180, le=180, description="Longitude of the location")],
) -> Annotated[CallToolResult, Forecast]:
    """Get weather forecast for a location."""
    points_url = f"{NWS_API_BASE}/points/{latitude:.4f},{longitude:.4f}"
    points_data = await make_nws_request(points_url)
```

**Definition.** The async function is a tool because `@mcp.tool(...)` decorates it, with `mcp` being the `MCPServer` instance. The decorator also receives a `title` and `annotations`. `WEATHER_TOOL_ANNOTATIONS` holds hints for hosts, such as that the tool only reads data.

**Inputs.** `Annotated` pairs each type with a Pydantic `Field` that gives a description and limits. Both values are inside their ranges. A latitude of 95 would break `le=90`, and the SDK would reject that call before the function ran.

**First request.** The tool starts at the forecast grid endpoint of the National Weather Service (NWS) API. NWS redirects coordinates longer than 4 decimal places, hence the `.4f` format. With `NWS_API_BASE` set to `https://api.weather.gov`, the URL is `https://api.weather.gov/points/38.5812,-121.4945`.

**HTTP helper.** `make_nws_request(url)` opens `async with httpx2.AsyncClient() as client` and sends a GET with the headers `User-Agent` and `Accept: application/geo+json` and with `timeout=30.0`. It calls `response.raise_for_status()` and hands back `response.json()`. Any exception makes it return `None`.

**Result shape.** The Pydantic model `Forecast` holds `latitude: float`, `longitude: float` and `periods: list[Period]`, ordered soonest first. A `Period` has a `name` such as Tonight or Tuesday, an integer `temperature`, a `temperature_unit` of F or C, `wind_speed`, `wind_direction` and `detailed_forecast`. Each is declared with `Field(description=...)`.